`/tmp` does not carry over when the 1-hour limit stops a sandbox in self-hosted Claude Managed Agents on Kubernetes or Docker Compose. Files written there are lost once the turn moves to a new sandbox. `/workspace`, the sandbox's working directory, behaves the opposite way: its files are kept across the switch. That includes whatever the interrupted tool call had already written, so the new sandbox can find leftovers from a call that never finished.